# Two Licenses Compared: Copyright and Patent in the k12-teacher-skills CLA

A Contributor who signs the Individual Contributor License Agreement v2.2 for Anthropic's k12-teacher-skills project grants two licenses. In the agreement, the "Work" means the products owned or managed by Anthropic, PBC, and a "Contribution" is original authorship intentionally submitted for inclusion in or documentation of the Work.

| | Copyright license (section 2) | Patent license (section 3) |
|---|---|---|
| Granted to | Anthropic and recipients of software it distributes | The same two groups |
| Terms | Perpetual, worldwide, non-exclusive, no-charge, royalty-free | The same five terms |
| Revocability | Irrevocable | Irrevocable, except as stated in section 3 |
| Permitted acts | Reproduce, prepare derivative works of, publicly display, publicly perform, sublicense, distribute | Make, have made, use, offer to sell, sell, import, otherwise transfer |
| Object of those acts | The Contributions and such derivative works | The Work |

The patent grant carries a limit on scope. It applies only to patent claims that the Contributor can license and that are necessarily infringed by the Contribution alone, or by its combination with the Work to which it was submitted.

Section 3 also holds a termination rule. If any entity institutes patent litigation against the Contributor or any other entity, alleging that the Contribution or the Work constitutes direct or contributory patent infringement, then any patent licenses granted to the litigating entity under the agreement for that Contribution or Work terminate as of the date the litigation is filed. A cross-claim or counterclaim in a lawsuit counts as such litigation.

Apart from the license granted to Anthropic and its software recipients, the Contributor reserves all right, title and interest in the Contributions.